An office manager at an architecture firm is asked by two colleagues how to give Claude access to their work. One keeps meeting notes in Notion. The other has folders of project documents stored only on her own computer. The manager doesn't know which option to recommend to whom.

Claude offers two kinds of connectors for reaching outside tools, and the choice depends on where the work lives. In most cases, a service hosted on the internet, like Notion or Slack, calls for a web connector, which links Claude to a cloud service. Local files and tools on a computer usually call for a desktop extension, which runs locally through the Claude Desktop app. So the first colleague should connect Notion with a web connector, and the second should install a desktop extension in Claude Desktop.